A question such as "What did we decide about the API redesign?" may have parts of its answer in a chat thread, an email and a design doc. Getting one coherent, attributed reply takes breaking the question down, searching each connected tool in a targeted way, and merging what comes back. All the connected tools are searched at the same time from a single query. This is how Anthropic describes Claude's work in its Enterprise Search plugin, part of the knowledge-work-plugins repository.